# Troubleshooting: Claude Code requests fail behind a proxy or gateway

These entries cover behavior that Claude Code 2.1.347 (December 14, 2026) introduced.

**The proxy rejects requests after the update.**
Requests to Bedrock, Google Cloud and the Claude apps gateway began carrying one more beta header in this release. If your proxy refuses it, configure the proxy to let it through. The alternative is to drop every beta header:

```bash
export CLAUDE_CODE_DISABLE_EXPERIMENTAL_BETAS=1
```

**A 400 error appeared, and the session carried on with fewer features.**
Behind gateways and on Bedrock, Vertex and Foundry, the release changed how Claude Code recovers from an unexplained 400 error. It retries once and then turns off optional API features. They stay off until you run `/clear`.

**A slow request gives up at 5 minutes.**
On custom base URLs, gateways, Bedrock, Vertex and Foundry, the wait for a first response was changed to end at 5 minutes. Earlier versions ended it somewhere from 5 to 6 minutes. Raise the `CLAUDE_STREAM_IDLE_TIMEOUT_MS` environment variable to wait longer.

**TLS fails with a certificate that the machine trusts.**
This was a breaking change. Claude Code started refusing trusted root and intermediate certificates that aren't marked as a certificate authority, and also those limited to another use. Being trusted is therefore not enough. Reissue the affected certificates and remove the old copies.